Checking whether an Anthropic service account has been archived means looking at `archived_at`, since a set value marks it as archived. Creation and last-update times are in `created_at` and `updated_at`, the account's tagged ID is in `id`, and the responsible actors are in `created_by_actor_id`, `updated_by_actor_id` and `archived_by_actor_id`. In the public beta Anthropic Terraform provider, these make up the read-only attributes of the `anthropic_service_account` resource.